**Handover memo: the file inventory tool (Go, Claude Files API)**

You are taking over the small command-line tool that shows what our team has stored through the Claude Files API. It is written with the Claude API Go SDK. These are the things I had to learn while building it.

*How it talks to the API.* Everything goes through `client.Files`, with no beta header, since the Files API is no longer in beta. Keep the SDK at 1.65.0 or newer, as this way of calling the API depends on it.

*Which method backs which command.*

- `ls` calls `client.Files.List`.
- `info` calls `client.Files.GetMetadata`.
- `get` calls `client.Files.Download`.
- `rm` calls `client.Files.Delete`.

Other services do the uploading with `client.Files.Upload`, so the tool has no command for it.

*The expiry column.* A file can be given an expiry when it is uploaded, and its metadata reports that moment in `ExpiresAt`. For a file with no expiry, the SDK leaves `ExpiresAt` as the zero `time.Time`. The tool tests for that before formatting the value, where `meta` is the file's metadata:

```go
if meta.ExpiresAt.IsZero() {
    fmt.Println(meta.ID, "no expiry")
} else {
    fmt.Println(meta.ID, meta.ExpiresAt)
}
```

Remove the test and the column fills with Go's empty date, which looks like a file that expired long ago.

*The old header.* You may find `files-api-2025-04-14` in older snippets around the company. That was the Files API's beta header. Requests that still send it receive the expiry time only for files where one was set. The tool is built around `ExpiresAt`, so leave the header out and stay on plain `client.Files`.